`Bus error` and `oh no: Bun has crashed` are messages that Claude Code can show while a session is running. Although their wording differs, the two share one fix, which is to keep the executable readable. The timing is part of the diagnosis: this remedy applies when either message appears during an active session.